**Beginner here. I have saved chats from Claude Opus 4.8 and from Claude Opus 5 and want to continue both on Claude Haiku 5.5. Will they behave the same?**

They won't. Claude Haiku 5.5 can use earlier reasoning from Claude Opus 4.8, Claude Sonnet 5, Claude Haiku 4.5 and earlier models, so the Opus 4.8 chat keeps its `thinking` blocks.

The Opus 5 chat counts as a downgrade, meaning the new model can't read those blocks. The same is true of a move onto Claude Haiku 5.5 from Claude Opus 5.5, Claude Sonnet 5.5 or any Claude Fable or Claude Mythos model. The blocks are dropped for that request with reason `model_binding_mismatch`, and the response is a 200 whether `prefix_mismatch_behavior` is `"error"` or `"drop_block"`.